**Our campaign only just launched and has barely spent anything. Will the commerce-agents merchant agent still suggest moving money around based on it?**

It is instructed not to. Under the marketing-campaigns skill in anthropics/commerce-agents, a campaign with a short window or thin spend is reported as too early to read and too early to reallocate budget on. The skill also asks Claude to say when to look again by giving the date on which the campaign becomes worth reading. That date is taken from two inputs: the campaign's own dates and the local time Claude was given.